**Study notes: Claude Tag credential limits, largest to smallest**

Sorting the limits by size makes them easier to remember. They apply to requests that add or update a Bundle's credentials in the Claude Tag API, which is in beta for Claude Enterprise organizations only. A request that breaks any of them gets `400` with no error code.

**65,536 bytes: keys.** The top tier has two fields. One is `key`, the secret of a `gcp_service_account_key` credential. The other is `private_key`, the RSA key in PEM format that an `oauth2_jwt_bearer` credential uses to sign its JSON Web Token (JWT).

**8,192 bytes: other secrets.** This is one eighth of the top tier. It covers a `basic` credential's `password` and the `value` of each entry in `headers`.

**4,096 bytes: JWT settings.** Five fields of `oauth2_jwt_bearer` each get this much: `token_endpoint`, `issuer`, `audience`, `subject` and `scope`.

**512 bytes: `username`.** It also has a minimum of 1 byte.

**128 bytes: short pieces.** A header's `name` and each `path_prefixes` entry stop here.

Some numbers don't belong on the byte scale:

- **255** is a character count. It applies to `display_name`, the only text field whose limit is in characters.
- **1–16** is an entry count for `headers`. The list needs at least one header.
- **1–3,600** is a range in seconds for `jwt_lifetime_seconds`, so a JWT can be valid for an hour at most.

To practice, place these values: a 5,000-byte `scope`, a 5,000-byte header `value` and a 5,000-byte `key`. Only the `scope` is over its limit.